**I'm sketching a dashboard for our agent sessions. What information comes back for each one when I list them?**

Each item in the `data` array from List Sessions (`GET /v1/sessions`, Claude API Managed Agents beta) is a `BetaManagedAgentsSession`. A sample session object carries these fields:

- Identity: `id` (such as `sesn_011CZkZAtmR3yMPDzynEDxu7`), `type` (`"session"`) and `title`.
- Setup: `agent`, `environment_id`, `deployment_id`, `resources`, `vault_ids`, `metadata`, `budget` and `async_tools`.
- State and results: `status` (`"idle"` in the sample), `outcome_evaluations`, `stats` and `usage`.
- Timestamps: `created_at`, `updated_at` and `archived_at`.

In that sample, `budget` and `archived_at` are null, `agent` is a nested object with its name, model, tools and version, and `usage` includes token counts.